A property-management portal's script got a 503 while adding a branch office to the networks permitted to use Claude. It reported "not applied" to the team, but an hour later the branch was working fine.

A 503 from the Admin API's IP allowlist endpoints (beta, header `admin-ip-allowlist-2026-10-22`) means the list couldn't be read or saved, or that the save couldn't be confirmed. A refused request saves nothing, but after a 503, a timeout or an automatic retry, an earlier attempt might have been saved.

The script should wait a few seconds and read the list before trying again. In the Python SDK:

```python
import time

time.sleep(5)
allowlist = client.beta.organization.ip_allowlist.retrieve()
saved = "203.0.113.0/24" in allowlist.ip_ranges
```

If nothing else changed the list, repeating a write that was already saved changes nothing.